**Our legal team has a contract playbook. My understanding is that Claude Cowork does a first pass against it and leaves the uncovered issues to us. Correct?**

That matches how Anthropic presents it. For first-pass contract review, you point Claude Cowork at the folder of inbound agreements and at your playbook, and it reviews all the contracts at once. You get one memo per contract. Each departure from the playbook that Claude identifies is cited to the clause where it appears. Where the playbook doesn't cover something, Claude marks that gap for your review. The citations apply to departures it identifies, and Anthropic frames the whole task as a first pass that comes back to you.